**Q: We run VPC Service Controls. Claude Tag's federated Google Cloud access returns `injection failed` (502). Where would a perimeter block be logged, and what's the fix?**

A VPC Service Controls perimeter is one of the things that can refuse a request from Claude Tag's federated agent access. When it does, the refusal is recorded in the Policy Denied audit log of the project that holds the workload identity pool or the service account. Claude's error message doesn't name the failing check, so that log is where you confirm that the perimeter was responsible. To fix it, add an ingress rule.